The identity team at a podcast hosting service tells the operator that its authorization server requires a client, and hands over the name `cma-deployment-1`. The operator needs a place for it in the settings file of the self-hosted Claude Managed Agents server.

With workload authorization grants (beta), where the server trades a signed grant for an agent's OAuth access token, the name goes in `client_id` on the authorization server's entry. The field is for authorization servers that require a client.

```yaml
agent_identity:
  wag:
    authorization_servers:
      - issuer: https://login.example.com
        client_id: cma-deployment-1
        urls:
          - https://mcp.example.com/tickets
```

Two cautions apply to this part of the file. If the authorization server is Keycloak, `urls` lists only one MCP server's full URL. Each token endpoint also stays out of `agent_identity.direct.audiences`, because an MCP server could offer an agent token at that endpoint as a grant.